California's row in the jurisdiction table of the employment-legal `cold-start-interview` skill (Anthropic's claude-for-legal repository) lists four special rules: no non-competes, final pay due on the last day (or within 72 hours if the employee quits without notice), meal/rest break penalties, and PAGA (Private Attorneys General Act) exposure. Its Auto-escalate column covers any termination and any restrictive covenant. Once the practice profile is written, the skill tells the user: "Here's your jurisdiction table. The California row is the one to double-check."